**Q: I'd like to keep my whole Agent Skill in one file so nothing gets lost. Finance, sales and product notes all go in `SKILL.md`, however long it gets. Any downside?**

There is one once the file gets long. For optimal performance, keep the `SKILL.md` body under 500 lines, because every token in it competes with conversation history after Claude loads it. Move the excess into separate files using progressive disclosure, the pattern in which Claude reads only the files a task requires:

```
bigquery-skill/
  SKILL.md
  reference/
    finance.md
    sales.md
    product.md
```

Here `SKILL.md` is an overview pointing to the reference files. Keep those file references one level deep. Files that Claude hasn't read consume no context tokens, so a revenue question loads `finance.md` and leaves the other two untouched.